**Attach the key before the first request**

A warehouse inventory bot handles traffic around the clock in one busy workspace on Claude Platform. Its developer wants a clean cutover to the company's own encryption key, and her idea is to attach the key at midnight and call everything after that moment covered.

Customer-managed encryption keys (CMEK) don't switch that sharply in a workspace already in use. There the key can take up to a day to take effect, and data written in the meantime stays under Anthropic's key.

A fresh workspace gives her the clean line. On Claude Platform and Claude Platform on AWS, a key attached to a workspace before its first request takes effect with that request. Anthropic recommends a new workspace for this reason. The order is to create the workspace, attach the key, and only then send the bot's traffic to it.